**`opus` and `sonnet` on third-party Claude Desktop deployments**

`opus` and `sonnet` are short names that each stand for a specific Claude model. On third-party (3P) deployments, Claude Desktop v19.39161.7 (2026-12-21) pointed `opus` at Opus 5.6 and `sonnet` at Sonnet 5.6, with all providers and most gateways. Two cases were excepted and kept older models. One was Amazon Bedrock in Europe, Japan and Australia, where AWS has the new models only as `global.`. The other was Bedrock Mantle, for as long as it lacks the new models.